**What `--raw-output` changes about `--format yaml`**

`--format yaml` in the Claude API's `ant` CLI collects a list's items, or a stream's events, into one YAML list, and a YAML parser can read the result. Combining it with `--raw-output` changes the shape: strings selected by `--transform` (a GJSON path that picks out part of each item) print as plain lines instead.

```bash
# One YAML list of agents (beta)
ant beta:agents list --format yaml

# Plain lines, one name each
ant beta:agents list --format yaml --transform name --raw-output
```